**Adjusting thinking between turns of a cached Claude conversation**

An application that raises the thinking budget in extended mode for a harder question, or switches thinking modes partway through a conversation, loses its cached message prefixes on the Claude API. Cached system prompts and tool definitions can be lost as well, since the thinking configuration becomes part of the rendered prompt. Setting a different `output_config.effort` value can have the same result. In prompt caching this effect is called cache invalidation.